Priya, a network engineer at a logistics firm, opened the in-app configuration window of Claude Desktop on third-party (3P), exported the allowlist from the **Egress** section, and loaded it into the perimeter firewall. A week later, tickets arrived about failed sign-ins and plugins that never updated.

The **Egress** section computes its list from the current settings, but it can leave out the hosts for four features: the local Microsoft 365 connector, automatic plugin updates in local Code sessions, **Sign in with Claude Console**, and Import from claude.ai. Priya should check which of these her company uses and allow their hosts on the perimeter firewall even when the list doesn't show them. For plugin updates, that means hosts such as `github.com`. For Console sign-in, it includes `platform.claude.com` and `hcaptcha.com`. HTTPS traffic is allowlisted by hostname (SNI), and path-level rules aren't required.